A game studio's tech lead reports that Claude Code stopped acting on the repositories of one of the studio's GitHub accounts. Nobody on the team recalls changing anything.

An administrator can check the Claude Compliance API for changes to app installations. An installation is a GitHub organization or user account where the Claude GitHub App or the Claude Approvals GitHub App is installed. `github_app_installation_linked` means an installation was linked to the organization, which lets the organization's Claude Code features act on that GitHub account's repositories through it. `github_app_installation_unlinked` means it was unlinked, and those features can no longer act on the repositories through that installation.

```http
GET /v1/compliance/activities?activity_types[]=github_app_installation_linked&activity_types[]=github_app_installation_unlinked
```

An unlink event around the time the problem began would match the tech lead's symptom.